Cream in light mode and dark brown in dark mode is the sample theme Anthropic suggests for a first try at restyling the Code tab in the Claude desktop app. To get a look like that, the user asks Claude to make a mod, doing so from a local Code tab session. This is the starting step for Claude Code desktop theming.